An `auth.type` of `"basic"` makes a Claude Tag Bundle credential, the secret a Bundle holds for an outside service, send a username and password by HTTP Basic authentication. `username` takes 1 to 512 bytes. `password` takes up to 8,192 bytes and can be empty. The API never returns either value. In the Claude API's beta Update Bundle Credential endpoint, this object replaces the whole existing `auth` object.

```json
{
  "auth": {
    "type": "basic",
    "username": "billing-bot",
    "password": "example-password"
  }
}
```